A recurring routine in Claude Tag is a scheduled job that runs repeatedly. When it can't reach its GitHub repository, it skips the current run and tries again at its next scheduled time. The retries have a limit: after three consecutive failed runs that span at least an hour, the routine disables itself. One-time jobs follow a different rule and are disabled on their first failure.